**I'm brand new to the Meta Ads by Markifact plugin for Claude and honestly don't know where to begin. Does it have anything that walks you through it?**

It does. The plugin includes a component named `getting-started`, which is meant for onboarding or for guidance on the plugin's workflow. It teaches how to use the Markifact plugin to discover marketing operations and run them, how to select connections and accounts, and how to work with files. A newcomer who isn't sure how to pick the right account before running an operation is asking the kind of question it covers. Someone who has already onboarded can still use `getting-started` for guidance on the workflow.